`/analyze-option-vol`, from the LSEG Financial Analytics Plugin, instructs Claude to work out whether the underlying is equity/index or FX so that it selects the correct volatility surface tool. The command states the rule this way:

```
**For equities/indices/futures:** Call `equity_vol_surface`.

**For FX:** Call `fx_vol_surface`.
```

Futures therefore go to the same tool as equities and indices, and only currency pairs use the FX tool.